**Questions and answers: outside counsel and the written-consent skill**

These answers describe the written-consent skill of the corporate-legal plugin, found in Anthropic's anthropics/claude-for-legal repository. The skill drafts unanimous written consents, by which a board or committee acts without meeting.

*Which approvals does the skill regard as ordinary consent business?*
In its view most routine board approvals need no meeting. Officer appointments, equity grants, bank authorizations, intercompany arrangements and contract approvals above the officer threshold are its examples.

*When does it recommend outside counsel?*
Its scope warning says review is prudent for major one-off actions regardless of what the skill produces. Named categories are M&A transactions (asset purchases, stock purchases, mergers and investments), financing rounds, equity issued to new investors, change-of-control provisions, dissolution or winding down, and material real estate transactions. Any action that will be scrutinized in a subsequent due diligence process is covered too.

*Does a major one-off flag prevent drafting?*
On its own it does not. The skill is set up to raise the flag automatically, and the user may proceed after considering whether a draft adapted from precedent is sufficient. Absent a same-day signature request, the normal flow continues with an "Outside counsel review recommended" flag and no hard stop.

*Why do same-day signatures on major actions go through outside counsel review?*
The skill's explanation reads: "Not because the plugin can't draft it — because a wrong consent on a major action is a one-way door, and the urgency pressure is exactly when mistakes happen."

*Where can a user without outside counsel turn?*
The same-day stop message suggests the professional regulator, which can point to a lawyer referral service that can find one same-day if needed. Listed regulators are the US state bar, the SRA/Bar Standards Board in England & Wales, the Law Society in Scotland/NI/Ireland/Canada/Australia, or the local equivalent.